**I'm new to the HR team and was told to use /first-week-plan in Claude. What information should I have ready before I start?**

Have four details on hand: the new hire's name, their role, their location, and their start date. In the example from Claude Academy's HR tutorial, asking for these is the first step of `/first-week-plan`, a skill (saved instructions for one task) that drafts a new hire's first week. Location matters because the skill picks the leave addendum for that place. For the tutorial's fictional hire, the role was Senior Data Engineer, the location was London, and the start date was Monday 21 September. If your team wrote its own version of the skill, its questions may differ.